**The `changed-external` output**

`changed-external` is one of the five outputs of `validate-plugins`, the CI action for Claude plugin marketplace repositories in anthropics/claude-plugins-community. Its value is a JSON array of objects shaped `{name, source, strict}`. The `strict` field is `false` only when it was explicitly set that way. If the value is absent or null, the entry is treated as strict.